**Q: Our pricing deck gets remade every quarter and my bookmark is two versions behind. Isn't Claude Tag only for answering questions about what's inside a doc?**

No, Claude Tag can also locate the current version of a document for you. Post this in the Slack channel:

```text
@Claude find the latest pricing deck and post where it lives.
```

Claude searches the docs connected to the channel and replies in the thread with the location. The same kind of prompt suits any document that is recreated regularly and leaves saved links stale. To search Google Drive, Notion or Confluence, the channel needs a "Knowledge and docs" connection, which an admin can add if it is missing.